Most of what a music-school scheduling app asks Claude for, such as term plans, can take its time. A single feature cannot: the suggested subject line shown while a teacher composes an email. The developer considered building a second client only for that call.

With the Anthropic Java SDK, one client is enough. A `com.anthropic.core.RequestOptions` object passed as an extra argument sets the timeout for that call alone, and the other non-streaming calls keep the client's default, which is 10 minutes unless configured otherwise.

```java
import com.anthropic.core.RequestOptions;
import com.anthropic.models.messages.Message;
import com.anthropic.models.messages.MessageCreateParams;
import com.anthropic.models.messages.Model;
import java.time.Duration;

MessageCreateParams params = MessageCreateParams.builder()
    .maxTokens(1024L)
    .addUserMessage("Suggest a subject line for a recital reminder.")
    .model(Model.CLAUDE_OPUS_5_6)
    .build();

Message message = client
    .messages()
    .create(params, RequestOptions.builder()
        .timeout(Duration.ofSeconds(30))
        .build());
```